**Just checking before I install: for issue and project tracking, the Data Analyst plugin in Anthropic's knowledge-work-plugins repo includes Atlassian, and Linear is only an alternative?**

That's right. The Data Analyst plugin has a project tracker category, which its files refer to with the placeholder `~~project tracker`, a stand-in for whichever tracker you connect. The server it includes for that category is Atlassian (Jira/Confluence). Linear is listed as another option, and so is Asana. The plugin's CONNECTORS.md explains that workflows are described by category and not by product, and that any MCP server in a category works, so a team on Linear or Asana can connect an MCP server for its own tracker.